Some requests ask for a heightmap, terrain or landscape of a real location to use in a game. Others want game terrain that resembles a real location, and still others ask which tool or website produces this material or where it can be obtained. All of these cases are the intended use of one component in the Claude marketplace plugin 3D Terrain Design for Games, the one named 3d-terrain-design-for-games.